An IT team that wanted identical settings on every computer running the Claude Science desktop app couldn't use registry policy keys or a system-level managed-preferences file, because the app read neither. With no native MDM channel on Windows, macOS or Linux, the supported route was to push a file to each member with device-management or endpoint tooling. That file was config.toml, located at `%USERPROFILE%\.claude-science\config.toml` on Windows and `~/.claude-science/config.toml` on macOS and Linux. Claude Science is now in Claude; access to the standalone desktop app ended on December 16, 2026, or January 8, 2027 for Enterprise.